With `"stream": true` in its JSON body, a Claude Messages API request is answered with a stream of Server-Sent Events (SSE). Anthropic's cURL streaming example combines this field with the model `claude-opus-5-6` and a `max_tokens` of 64000, whereas the non-streaming example sets `max_tokens` to 16000. The streaming body is:

```json
{
  "model": "claude-opus-5-6",
  "max_tokens": 64000,
  "stream": true,
  "messages": [{"role": "user", "content": "Write a haiku"}]
}
```